**The `source` field on `platform_workspace_created`**

In the Claude Compliance API activity feed, read with `GET /v1/compliance/activities`, the activity type `platform_workspace_created` (object `PlatformWorkspaceCreated`) has an optional field named `source`. Its value is `claude_code_sign_in` when the workspace was created automatically because the activity's actor signed in to Claude Code. For any other workspace creation, the field is absent. The schema types `source` as `"claude_code_sign_in"`, `"unspecified"` or null, so parsing code should accept all three and also handle a missing field.